Scheduled exports stop running silently: nothing announces the failure, and the folder simply stops getting newer files. The access ladder in the `custom-connector` skill of the Claude for Manufacturing plugin lists this as a drawback of Tier 7, its scheduled export rung. The ladder points to this silent failure to explain why one safeguard in the plugin is compulsory and not an optional extra, namely the freshness check in the `data-consolidate` skill.